Being listed as supported is no guarantee that a beta header is accepted. Claude Haiku 4.5 on Amazon Bedrock's `bedrock-runtime` endpoint shows this: it might return a 400 error when a Messages API request sends `thinking-display-titles-2026-12-01`, as might other Claude 4.6 and earlier models there. Omitting the header and using another display value is the fallback. Claude Haiku 5.5, the other Haiku model listed, is free of the warning. That header enables thinking titles, beta progress lines streamed during reasoning.